`STREAM_CLOSE_REQ` is the message a backend sends to ask for a clean shutdown of a Zoom RTMS stream. The RTMS connection reference in the Zoom plugin (partner-built/zoom-plugin in Anthropic's knowledge-work-plugins repository) sends it over the signaling WebSocket, the control connection, and not over the media socket that carries audio or video:

```javascript
signalingWs.send(JSON.stringify({
  msg_type: 21, // STREAM_CLOSE_REQ
  rtms_stream_id: streamId
}));
```

The value 21 needs checking. That reference warns that the March 2026 changelog did not publish numeric values for the new message types, and it advises consulting the protocol definitions before hard-coding them.